**Scheduled tasks for custom Claude for Android widgets**

A scheduled task is what Claude sets up in the chat for custom Claude for Android widget content such as a morning digest. Each run counts toward usage limits. Claude is told not to send email or messages from a widget's task, but it can save a Gmail draft or show the text on the widget. The task keeps running if the user removes the widget from the home screen, signs out, or uninstalls the app. To stop it, delete it under Scheduled; deleting the widget in the app usually does that too. Custom widgets are in beta on Pro, Max, and Ultra.